Hoping to save tokens, a sales-pipeline agent offers Claude only the functions that seem relevant to each message: contact lookup on one turn, meeting booking on the next. Cache reads drop to zero in mid-conversation, and the developer wants to confirm why.

Cache diagnostics on the Claude API compares each request with the one named in `diagnostics.previous_message_id`, and here `cache_miss_reason` has the type `tools_changed`. It means the `tools` array differs: tools were added, removed or reordered between turns, or a tool's `input_schema` JSON was serialized non-deterministically. Filtering by turn is a case of adding and removing. The agent should send the same tool list on every turn, in a fixed order. Its schemas also need deterministic serialization, for example with sorted keys, so that an unchanged definition produces the same bytes each time.